A backend developer inherits a repository with project notes for Claude Code scattered through several folders. Some look old and some look thin, and she has no quick way to tell which ones need work.

The claude-md-improver skill handles this kind of cleanup. It is part of the CLAUDE.md Management plugin, at `plugins/claude-md-management` in the GitHub repository anthropics/claude-plugins-official. CLAUDE.md files hold the project context that Claude Code works from. The skill audits, evaluates and improves them across a codebase so that Claude Code has optimal project context.

It works in order: it scans for all CLAUDE.md files, evaluates their quality against templates, outputs a quality report, and then makes targeted updates. The updates come only after she has seen the report and approved them. The plugin's README gives this sample request:

```
"audit my CLAUDE.md files"
```